**Q: We run SAP and a homegrown MES. I take it Claude for Manufacturing is no use to us, since neither is a supported connector?**

That's mistaken. The plugin's four supported connectors are Microsoft 365, Oracle NetSuite, Infor M3 and Autodesk Fusion, but any other system is accepted by name during onboarding. SAP, SolidWorks, Limble and a homegrown MES are the skill's own examples. A system named this way runs on exports from then on. Step 12, the last step of the onboarding skill, reports how each such system could be connected. The connecting itself is done by a separate skill, `custom-connector`, later and when the plant chooses.